**Why a one-turn reminder ends before the human replies**

In an agent loop on the Claude API, several tool rounds can pass before a person types again. A developer might expect a reminder to last through all of them. Tool output goes back in user messages, though, and one made up entirely of `tool_result` blocks qualifies as the next user message. A system message sent in this form, using the beta `mid-conversation-system-clear-at-2026-08-21`, is cleared as soon as those results are sent:

```json
{"role": "system", "clear_at": "next_user_message", "content": "Prefer read-only commands for this step."}
```